Having just taught his document-management server to accept PDFs, a solo developer wants proof that it works before Claude is involved. File transfers for Claude connectors use the experimental MCP extension `io.modelcontextprotocol/files`, and the testing order is the server on its own first, with curl, and then Claude Code. An upload's first call is a `tools/call` request, sent with his own address, token, tool and arguments:

```bash
curl --include 'https://mcp.example.com/mcp' \
  --header 'Authorization: Bearer TOKEN' \
  --header 'Content-Type: application/json' \
  --header 'Accept: application/json, text/event-stream' \
  --header 'MCP-Protocol-Version: 2026-07-28' \
  --header 'Mcp-Method: tools/call' \
  --header 'Mcp-Name: save_to_folder' \
  --data '{"jsonrpc": "2.0", "id": 1, "method": "tools/call", "params": {
    "name": "save_to_folder",
    "arguments": {"folderId": "fld_8c1a", "file": {
      "id": "file-1", "name": "Q3 report.pdf",
      "mimeType": "application/pdf", "size": 41204133}},
    "_meta": {
      "io.modelcontextprotocol/protocolVersion": "2026-07-28",
      "io.modelcontextprotocol/clientInfo": {"name": "test", "version": "1"},
      "io.modelcontextprotocol/clientCapabilities": {"extensions": {
        "io.modelcontextprotocol/files": {"upload": {}, "download": {}}}}}}}'
```

The tool's name appears twice: in the `Mcp-Name` header and as `name` in `params`. The server should respond with an upload request, a result that tells the caller where to send the file. The later Claude Code test needs a published Connectors Directory listing with approved hosts.